One fortieth, one twentieth or one tenth of the base input price is what a token read from Claude's prompt cache costs, and the model decides which. The tenth (0.1x) is the standard rate for most Claude models. The twentieth (0.05x) belongs to Claude Sonnet 5.5, Claude Sonnet 5.6, Claude Opus 5.5 and Claude Opus 5.6. The fortieth (0.025x) applies to the 5.1 and 5.2 versions of Claude Fable and Claude Mythos. Anthropic bills these reads under the heading "Cache hits and refreshes."